Step 5 of `/oss-review`, the open source compliance skill in Anthropic's claude-for-legal ip-legal plugin, is titled "Flag failure modes." It instructs Claude to call out five problems in a top-of-memo section whenever they appear: unknown licenses, license files that conflict with file headers, incompatible license combinations, non-OSI licenses posing as open source, and license changes. For a conflict between a license file and headers, the skill says to read both and report the conflict.